**How to forecast without a subagent in StockPilot**

The `forecasting` skill in the StockPilot workshop (Code with Claude 2026, Workshop W5) gives its inventory agent two ways to forecast demand: code execution, called Path A, and a forecaster subagent, called Path B. Calling a subagent unnecessarily wastes turns, the skill says, and leaving it out when it is needed gives a bad number. These steps cover Path A.

**Step 1: Confirm that the task qualifies.** All four tests must pass. The horizon cannot exceed 14 days, `is_seasonal` must be 0 for the product, `promo_next_month` must be 0 as well, and the task must not mention a promo, a holiday or a trend change. When they pass, the forecast is just a rolling mean.

**Step 2: For one SKU, run the bundled script.** It takes the SKU and the horizon as arguments:

```bash
python .claude/skills/forecasting/rolling_mean.py SKU-0057 14
```

The skill puts the cost at one Bash call and about 200 tokens, with no subagent involved. The script is roughly 20 lines long, and the skill invites the agent to read it if it needs adapting.

**Step 3: For many SKUs, use the batch script.** A sweep such as the daily low-stock check needs days-of-cover figures for many products at once. The skill says not to loop tool calls for this and to run the following instead:

```bash
python .claude/skills/forecasting/batch_days_of_cover.py 20
```

The output is JSON listing the 20 most urgent SKUs, ranked by days-of-cover. This one command replaces the 100+ `get_stock_level` / `get_sales_velocity` calls that the original agent made on the workshop's eval task F1.